**Q: Isn't Anthropic's TypeScript SDK Node-only? And is the Python one still just blocking calls?**

Neither is accurate. The Anthropic TypeScript SDK supports Node.js, Deno, Bun, and browsers. It is published on npm as `@anthropic-ai/sdk`, and its latest version is `1.25.0`. The Anthropic Python SDK includes both a sync client and an async client, so you can choose blocking or asynchronous calls, and it uses Pydantic models. On PyPI the package is named `anthropic`, with `2.25.0` as the latest version. Watch the naming difference when you add dependencies: the npm package is scoped under `@anthropic-ai`, while the PyPI package is the single word `anthropic`.